**Are the diagrams Claude draws in chat generic, or can it work from my own lecture notes and lab results?**

They are built from what you give Claude. For an inline visual (a diagram, chart or tool inside the chat answer), Claude can use the conversation's context, files you uploaded, or what it knows about you. Bring lab data, lecture notes or a difficult problem, and you can get a chart, a map of how the ideas connect, a quiz or a correction built around that material. One prompt to try: "These are my notes so far. Map how the ideas connect so I can see what's still missing." This beta feature covers all plans on claude.ai web and the desktop apps, not mobile yet.